# Troubleshooting: moved to emeritus status in the MCP project

**Applies to:** roles in the Model Context Protocol (MCP) project under SEP-2148, the MCP Contributor Ladder, a Final process proposal created on 2026-01-15. Emeritus is the status that inactive role holders may be moved to. The ladder says they "may be moved", so passing a threshold makes the move possible rather than automatic.

**Symptom: you were a Member and are now emeritus.**
Cause: a Member with no contributions for 3 months may be moved.
Fix: re-engage through a simplified re-familiarization process.

**Symptom: you were a Maintainer and can no longer merge.**
Cause: a Maintainer with no contributions for 6 months may be moved to emeritus following review by Core Maintainers, and merge rights are revoked at that transition.
Fix: complete security and governance onboarding again. The simplified process described for Members does not replace this step.

**Symptom: you are a Core Maintainer who has been away.**
Cause: for this role the measure is participation in governance or technical decisions. Six months without any may lead to emeritus status following review by Lead Maintainers, the founders' role with ultimate project authority.
Prevention: tell the project about reduced availability before it becomes a gap. Core Maintainers are expected to communicate this proactively because of the role's trust and visibility.

**Background:** Core Maintainers hold final authority over MCP's technical direction, the community's highest level of trust. Their number is intentionally limited to keep one coherent technical vision, and bandwidth problems are handled by delegating to Maintainers, Working Group Leads and Interest Group Facilitators instead of enlarging the group.